Assuming that everything numbered 4 is finished, an intern at a car-rental company proposes deleting every Claude 4-generation model from the support bot's routing table on the Claude API.

Five of those models are still Active, which means fully supported. Their tentative "not sooner than" retirement dates, earliest first, are:

| Model | Not sooner than |
| --- | --- |
| `claude-haiku-4-5-20251001` | October 15, 2026 |
| `claude-opus-4-6` | February 5, 2027 |
| `claude-sonnet-4-6` | February 17, 2027 |
| `claude-opus-4-7` | April 16, 2027 |
| `claude-opus-4-8` | May 28, 2027 |

None of the five has a deprecation date, and each listed date is an earliest bound. The team keeps these entries and orders its testing of newer models by that column. The dates cover Anthropic-operated platforms; partner-operated Amazon Bedrock and Claude Models on Google Cloud (Google managed) can differ.